**Q: Claude Code printed the notice below, and no browser window came up. I assume I have to repair my networking before I can log in?**

```text
The browser can't return the sign-in to Claude Code automatically. After you sign in, paste the code shown.
```

No, there's nothing you need to fix first. Claude Code couldn't open the port on `127.0.0.1` where the browser normally hands back the sign-in result, so it continues without that port. No browser opens in this case, which matches what you saw.

Finish the sign-in by hand:

1. Open the URL shown under the notice in a browser.
2. Sign in there. The browser then shows a code.
3. Paste the code into Claude Code at the `Paste code here >` prompt.

The sign-in continues from that point.